The import block of the complete example server in Anthropic's mcp-builder Python guide (`skills/mcp-builder/reference/python_mcp_server.md` in `anthropics/skills`) draws on five modules. `typing` supplies type hints, `enum` supplies `Enum`, `httpx` handles HTTP requests, `pydantic` supplies the input validation tools, and `mcp.server.fastmcp` supplies `FastMCP`, the high-level server framework in the official MCP Python SDK.

```python
from typing import Optional, List, Dict, Any
from enum import Enum
import httpx
from pydantic import BaseModel, Field, field_validator, ConfigDict
from mcp.server.fastmcp import FastMCP
```